**Q: I'm new to Managed Agents. Can Claude Code set one up for me from a web page I found, or from one of the Console templates?**

Yes to both. Claude Code 2.1.290 (October 5, 2026) added two forms of one command:

```
/claude-api managed-agents-onboard <url>
/claude-api managed-agents-onboard <quickstart-name>
```

Given a URL, the command sets up the Managed Agents pattern that the page describes, written as `ant apply` files. Given a quickstart name, it builds that Console quickstart template with the `ant` CLI, a command-line tool. To build the `deep-researcher` template, for instance, run:

```
/claude-api managed-agents-onboard deep-researcher
```